**Does max effort make a Claude Code model smarter?**

*My assumption is that cranking effort to max in Claude Code basically upgrades me to a more capable model. True?*

No. The effort level governs how hard the model works, and it has no effect on how much the model knows. Your level of capability comes from the model you choose, and effort is a signal of how hard you want that model to work.

Treat effort as a separate dial for cost and token usage that matters whichever model you run. The goal is to match it to the complexity of the task. A mismatch costs you in both directions: setting it higher than the task needs adds cost, and so does setting it lower than the task needs.